**We run Keycloak. Is `scope` optional on the credential, or do I have to fill it in?**

With Keycloak, always set it. An agent on self-hosted Claude Managed Agents uses a workload authorization grant (beta; your server gets an OAuth token per agent) through a vault credential whose type is `wag`. That credential's `scope` is a space-separated list. With other authorization servers you can omit it, and the authorization server's own rules then decide what access the agent gets. Keycloak is the exception.

The credential's `auth` object looks like this:

```json
{
  "type": "wag",
  "mcp_server_url": "https://mcp.example.com/tickets",
  "scope": "tickets:read"
}
```

For several scopes, put them in the same string with spaces between them.